**Q: Can I hard-code the user identity fields in Claude Desktop on 3P's OpenTelemetry export instead of using whatever the app detects?**

Yes, through `otlpResourceAttributes`. A static value there overrides either of the two identity attributes that Claude Desktop on third-party (3P) attaches to exported records.

If you set a static `enduser.id`, it wins over the signed-in user's identity. It also keeps being sent when `endUserAttribution` is `false`, the setting that otherwise removes `enduser.id` from the app and the export. If you set a static `process.owner`, it takes the place of the operating-system login name that the attribute normally holds.